An IT lead at an architecture practice wants staff to stop loading their own code-running plugins into Claude Code. She also suspects one engineer will edit his personal config to undo whatever she sets.

Such plugins are called mods, and the control is the `allowManagedModsOnly` option on Claude Code's built-in guard, a policy mod that loads ahead of every mod a user installs. She adds it to managed settings under `pluginConfigs`, keyed by `cc-plugin-sec-default@builtin`:

```json
{
  "pluginConfigs": {
    "cc-plugin-sec-default@builtin": {
      "options": {
        "allowManagedModsOnly": true
      }
    }
  }
}
```

The engineer's edits won't help him. Claude Code ignores this option in user, project, local, and `--settings` files, so the value she put in managed settings is the one that applies.